**Q: Two different failures on the eligibility list download both come back as 404. How do I tell them apart in code?**

Read `error.details.error_code` in the response body. The Claude API's Download Eligibility List endpoint (`GET /v1/user_profiles/eligibility_lists/{eligibility_list_id}/content`) puts its specific error codes in that field. The two 404 cases are `eligibility_list_file_retired` and `eligibility_list_not_found`, and a 503 can carry `authorization_check_unavailable`.

Those three codes are not the only possible failures. Like any method of the Claude API, this one can also return the general HTTP errors, so your handler should cover those as well. The endpoint is in beta (send `platform-efs-attestation-2026-11-05` in `anthropic-beta`) and is limited to platforms that Anthropic has approved for it.